The clinical-trial-protocol skill, a Claude Code skill in Anthropic's anthropics/healthcare repository, lists the key elements of informed consent under 21 CFR 50.25. They are the research purpose, duration, procedures, experimental nature, risks and discomforts, benefits, alternatives, confidentiality, compensation (if applicable), voluntary participation, withdrawal rights and contact information. The list belongs to subsection 10.1, Informed Consent Process, of the protocol that the skill drafts.